A computer science teacher projects Claude Code onto the classroom screen and likes students to read the short account of the reasoning that used to appear before an answer. After an update those passages vanished from her sessions.

What she misses are thinking summaries. Claude Code 2.1.89, released April 1, 2026, stopped generating them by default in interactive sessions. They were not removed, and one setting brings them back. She adds it to `settings.json`:

```json
{
  "showThinkingSummaries": true
}
```

With `showThinkingSummaries` set to `true`, the summaries are restored. Students who install 2.1.89 or a later version at home and want the same view should know that the setting name must match exactly and belongs in their own `settings.json`.